The initiating coverage research Skill, part of the Claude for Financial Services Skills (research preview, waitlist access), supports comprehensive company research for new coverage, including business model analysis, competitive positioning, and financial performance review. It produces an initiation report with an investment recommendation and price target, a detailed financial model with projections and valuation analysis, and an executive summary presentation for investment committee review. Suggested data sources are web search on key company developments, SEC filings (EDGAR), public company fundamentals from FactSet/CapIQ/Daloopa, and earnings transcripts from Aiera.